**Can I opt in to retention on a single Claude API request?**

*One call got refused for lacking data retention. I figured I'd flip something for that call and leave the rest alone.*

The fix sits at the workspace level rather than on the call. Certain Claude models require 30-day data retention, and a legacy zero data retention (Legacy ZDR) arrangement doesn't necessarily cover them. To use such a model with data retention, send the request from a workspace that has 30-day retention enabled.

Know the scope before you switch it on: the setting covers that workspace's requests to every model, including ones that don't require retention. If you'd rather keep zero data retention, pick a model without the requirement, such as Claude Opus 5.5, or use Enterprise Frontier Safeguards if your organization qualifies.